Email matching in Sign in with Claude (beta) runs in two stages. First, look up accounts by the ID token's `email` claim, ignoring case. Second, compare each address that comes back with the claim in your own code. The second stage is needed because a database might also match addresses that aren't the same, which could let the user into another person's account. An account whose address turns out to differ doesn't have the user's address, so it is left unchanged.